Someone who wants a Claude agent to work in a particular way has more than Claude's preloaded public skills to draw on in Notion. There is a marketplace of skills inside the product, and people are allowed to bring in skills of their own for their own agent. Product manager Eric Liu mentioned both options when Anthropic asked him why skills are such a big part of Notion's work on Claude Managed Agents.